Sharper footage that has not been redrawn, with the original length, sound and frame rate left as they were, is the result that one Claude marketplace listing describes for videos in a user's MegaScenes library. The listing names two upscalers used for this work, Topaz or SeedVR2. The plugin making the claim is HD Video Upscaler.